A software consultancy wants Claude Fable 5.2 for a code-migration tool, with zero data retention. A second team asks to share the same workspace for a clinic client's patient-message sorter.

The first goal has a route. Claude Fable 5.2 is a Covered Model, which normally requires 30-day retention. Covered Models can run with zero data retention under EFS ZDR, an arrangement in beta, if the organization qualifies for Enterprise Frontier Safeguards (EFS) and sets it up.

Sharing the workspace is ruled out. Protected health information (PHI), meaning individually identifiable health information, must never go to a workspace that uses EFS. EFS is not a HIPAA-eligible service and isn't covered under a Business Associate Agreement. To use PHI with a model that requires 30-day retention, the second team should contact Anthropic support or the account team about a separate HIPAA-ready organization and wait for confirmation that it's ready.